**Q: To press the Down arrow twenty times with the computer toolset, Claude has to send twenty separate key calls, doesn't it?**

No, one call can cover it. In the Claude beta Messages API, a key press arrives as a `BetaComputerKeyToolUseBlock`, a `tool_use` block with `name: "key"` and `toolset_name: "computer"`. Its input, `BetaComputerKeyInput`, has `text`, the key or key-combination to press, and an optional `repeat`, the number of times to repeat the key press. `repeat` defaults to 1, with a minimum of 1 and a maximum of 100, so twenty presses fit in a single block:

```json
{
  "type": "tool_use",
  "id": "call_1",
  "name": "key",
  "toolset_name": "computer",
  "input": {"text": "Down", "repeat": 20}
}
```